A grant writer is tired of pasting the same paragraph about her role and current project into each new chat in Word. Memory in Claude for M365 addresses this: Claude saves notes to use in later conversations, such as the user's role, her feedback on Claude's work, and details of her projects.

Two conditions apply. She must be signed in with a Claude account, and memory must be on. The notes are then stored on her device in the IndexedDB database `claude-memory`, which is scoped to one user. Each note holds its file name, its text, the user's ID, and the time it was last changed. A note can include content from a document Claude read, so text from her proposals may appear there.